**`client.Organization.TelemetryDestinations.Test`**

`client.Organization.TelemetryDestinations.Test` is the method in Anthropic's Go SDK that tests one of an organization's telemetry destinations. Its arguments are a `context.Context` and the destination ID as a string, with no params struct after them. The call goes to POST /v1/organizations/telemetry_destinations/{destination_id}/test, and the method returns a pointer to `anthropic.TelemetryDestinationTestResponse` plus an error.

```go
result, err := client.Organization.TelemetryDestinations.Test(ctx, destinationID)
// result is *anthropic.TelemetryDestinationTestResponse
```